**Q: Can I test just my screening setup with Binder Gauntlet, without designing any binders? And how much compute is that?**

You can, and it takes about one GPU-hour. The PD-L1 sample of the binder-gauntlet skill (GitHub repository anthropics/life-sciences) has two uses: a first run of the full guide, and calibrating the screen on its own. Calibration corresponds to Part 3 of the skill's `rubric.md`. You put the reference panel of control sequences through your screen and run nothing else. That panel holds the PD-1-based and antibody-based positives, the negatives (shuffled PD-1, barstar, Neoleukin-2/15 and an affibody), the barstar–barnase ceiling and, optionally, the human PD-L2 IgV domain as a counter-target.